**Q: We don't run any fancy agents, only a meeting notetaker. Is Claude Academy's "Tool or teammate?" exercise pointless for us?**

A meeting notetaker counts. The exercise, from the course Building Effective Human-Agent Teams, works for any AI tool that a team relies on, including a chat assistant or the AI built into your documents. You name the tool and its use in the provided prompt, then answer three questions about its sign-in, its memory between conversations, and what it can read. The prompt then asks for three results: whether the tool is a personal tool or closer to a teammate today, what your team is probably re-explaining or losing because of that, and the smallest change that would move it one step toward teammate. You finish by noting that change.